A community organizer is hosting an evening for customers and expects comments to arrive in scattered conversations. She wants them collected and sorted before everyone goes home.

The Claude Code team handled this with a temporary catch-all artifact, an artifact being anything Claude makes for you. According to Kevin Martin's December 16, 2026 claude.com article, the team hosted some members of the Claude Code community at its office in October, to hear directly how they were using Claude Code and how the product could improve. When guests provided feedback, the team had Claude add it to one artifact. By the end of the night, everything was in one place and organized by category, so the team could identify common themes and start acting on them.

The article files this under ephemeral artifacts, which serve a short-term purpose and are not maintained.